**Q: Claude Opus 5.5 fumbles with a thin scrollbar in my desktop app (Claude API, computer use toolset). What scrolling options does it have, and what else can I try?**

The `scroll` member of `computer_toolset_20260801` simulates the mouse wheel. `scroll_direction` is `"up"`, `"down"`, `"left"` or `"right"`, and `scroll_amount` is a count of scroll-wheel clicks. This input turns the wheel down three clicks at a given point:

```json
{
  "coordinate": [500, 400],
  "scroll_direction": "down",
  "scroll_amount": 3
}
```

Scrollbars, like dropdowns, are among the UI elements that can be tricky for Claude Opus 5.5 to manipulate with mouse movements. When you see that trouble, the suggested fix is to prompt the model to use keyboard shortcuts.